**Credentials and settings the Kubernetes agent deployment needs**

An Anthropic API key, tenant tokens, TLS files and two settings have to be in the cluster when the Claude Agent SDK Kubernetes hosting cookbook is deployed. The key goes in the secret `anthropic-api-key` as `ANTHROPIC_API_KEY`. The files `ca.crt`, `proxy.crt` and `proxy.key` go in `egress-proxy-tls`. Random tokens paired with tenant names go in `gateway-tenants`:

```bash
kubectl -n claude-agent create secret generic gateway-tenants \
    --from-literal=GATEWAY_TENANTS="$(openssl rand -hex 16):tenant-a,$(openssl rand -hex 16):tenant-b"
```

`AGENT_IMAGE` and `STANDBY_POOL_SIZE` (2 in the cookbook's example) belong to a ConfigMap called `agent-config`, also in the `claude-agent` namespace.